**Our support app is text chat today, and sometimes an agent really needs to see what the customer sees. Does the Zoom plugin for Claude describe anything like moving that conversation to video on Android?**

It does, under the name "Support escalation with media." This is one of the high-level Android scenarios for the Zoom Video SDK in the `video-sdk` skill of the Zoom plugin, found in the partner-built part of Anthropic's knowledge-work-plugins repository. In the scenario, a customer support app escalates from chat to live video. The session context and metadata are carried over from the CRM (customer relationship management) record, so that information comes along into the video session.